An edit form for a greenhouse-monitoring product lists every property of a grower's saved connection, and the developer must choose which inputs to leave enabled.

For a vault credential in Claude Managed Agents (beta), meaning a third-party secret registered for one end user, an update can change three things:

- the secret values, such as a new token or key;
- the `display_name`;
- on environment variable credentials only, `injection_location`, which scopes whether the secret is substituted into request headers, the body or both.

The `injection_location` fields merge one at a time. Sending `{"body": false}` disables body substitution and leaves `header` as it was. At least one location must stay enabled, so an update that would disable both returns a 400 error.

The form should show `mcp_server_url`, `secret_name`, `token_endpoint` and `client_id` as read-only, since those are locked after creation.